**What values can a Claude Enterprise member's role have?**

*I'm designing a table that mirrors our Claude Enterprise membership from the Admin API. I planned an array column for roles because I assumed people can hold several. What should I expect?*

A single-value column fits better, since each member holds exactly one organization role. Reads return one of five values:

- `user`: a standard member.
- `managed`: a member whose permissions come through the custom roles attached to their groups.
- `owner`: an owner of the organization.
- `membership_admin`: a member who is able to manage the organization's members.
- `primary_owner`: the primary owner, of which the organization has exactly one.

Keep custom roles apart from this field. They are attached to groups, and a member who gets permissions that way still shows the one organization role `managed`.